Hitting a weekly claude.ai limit that resets days from now won't trigger a countdown in Claude Code, because anything beyond 24 hours is left for you to start. The same holds for a limit on the Opus or Sonnet family when your current model belongs to a different family, although that exemption excludes `opusplan` and similar settings whose plan mode uses the limited family. Agent team teammate sessions and Remote Control sessions also get no unprompted countdown, though someone at the terminal can begin one. These are the exceptions to automatic continue, available from v2.1.234.